If Claude computes a figure from cited numbers while writing an asset-comps analysis, the citations go on the input numbers and the computed result carries none. Claude's own analytical interpretations also go uncited, as does general medical knowledge such as the fact that Phase 3 trials are larger than Phase 2 trials. These three exemptions make up the "DON'T cite" list in `asset-comps/references/04-writing-style.md`, the writing style guide kept in Anthropic's anthropics/life-sciences repository.